A web crawler assistant has just stored a progress note, "Job 7: 300 pages crawled so far, still running", when the user aborts the crawl. Claude hasn't responded to that note yet, and the developer's cleanup code simply appends a failure notice after it.

That code needs a check. The crawl is an async tool call on the Claude Messages API, and the note is a progress update, a late `tool_result` whose `status` is still `"running"`. When the application ends the call early with a `failed` result, it looks at what follows the call's last result in `messages`. If no response from Claude follows it, the application replaces that last result instead of adding a second one. Because the replaced block here is a progress update, its output about the 300 pages has to be carried into the new `failed` result's `content`. Otherwise that output is lost.